**Q: Two things I'm curious about with claude-for-legal's reg-gap-analysis skill: does it look at anything extra for companies that build AI rather than deploy it, and what does it do about banned uses?**

For builder contexts, this AI Governance plugin skill has Claude research whether the regulation carries model-level obligations. The ones it names are technical documentation, training data transparency, copyright compliance and systemic-risk testing.

On banned uses, which the skill calls prohibited practices, Claude checks the company's use case registry, the record of what AI it actually runs and under what conditions. Any use case there that might touch a prohibited-practice category is checked and flagged as critical regardless of the enforcement date. Both checks belong to the research done before the gap analysis is built.